**Holding off on shutdown until the Owner acts**

Killing every running component is a natural first reaction to a breached Claude Enterprise MCP tunnel, but doing it too soon can help the intruder. If your own stack disconnects before the tunnel is archived, a client run by the attacker could remain as the sole connection. The engineer therefore waits for the Owner to finish the **Archive** action and runs the stop commands immediately afterward. The step has urgency in its name, Stop the tunnel stack immediately, yet its starting signal is the archive.